A fitness company already streams trainer sessions inside its website, and its technical lead, Fatima, has been asked to bring them to phones and desktop apps as well. She wants to know whether the guidance she used with Claude covers more than browsers.

It does. The `build-zoom-meeting-sdk-app` skill in the Zoom plugin, a Claude plugin for planning, building and debugging Zoom integrations, routes to platform guides for the Zoom Meeting SDK on nine targets: Android, iOS, macOS, Unreal Engine, Linux, React Native, Electron, Windows and Web. The Web guide covers both Component View, which embeds a meeting in a div, and the full-page Client View.

For phones, Fatima's team would use `android/SKILL.md`, `ios/SKILL.md` or `react-native/SKILL.md`. For desktops, the options are `macos/SKILL.md`, `windows/SKILL.md` and `electron/SKILL.md`. The web reference is `web/references/web.md`.